**Timeline of a related-skills-surfacer run**

The `/related-skills-surfacer` skill belongs to legal-builder-hub, the plugin for finding and installing community legal skills in Anthropic's claude-for-legal repository. Its instructions to Claude unfold in this order.

**Trigger.** A user asks for skill recommendations, or says something like "is there a community skill for this" or "what else is out there". According to the skill's description it also runs passively within other plugins' workflows, although that depends on Stop hook wiring that is not set up by default.

**Loading.** Before any matching, Claude is directed to read `~/.claude/plugins/config/claude-for-legal/legal-builder-hub/CLAUDE.md` for two things: the practice profile, and the installed skills, so that nothing already installed is suggested. The registry cache from the registry-browser skill is loaded as well.

**Matching.** Claude checks what other plugins have been doing and matches that against the registry.

**Closing.** The run ends with the next-steps decision tree defined under `## Outputs` in CLAUDE.md. Five branches come by default: draft the X, escalate, get more facts, watch and wait, and something else. Claude is told to adapt them to what the skill just produced, because they are "a starting point, not a lock-in". The skill puts it this way: "The tree is the output; the lawyer picks."

**Later runs.** A skill that has been surfaced once is not to be surfaced again. If the user did not install it the first time, the assumption is that they saw it and decided against it. The file `references/surfaced.json` keeps track of these dismissals.